**Our collector routes spans by team and environment. I believe the Claude Office add-in already labels its service name and version, so we only add our own tags. Have I got that right?**

Yes. The add-in already sets `service.name`, `service.version` and `git.sha`, and whatever you supply is merged on top. Put your tags in the `otlp_resource_attributes` manifest key, which adds attributes to the OpenTelemetry Resource on every span. It exists for collectors that require specific resource attributes for routing or attribution. The value follows the `key1=value1,key2=value2` format of the standard `OTEL_RESOURCE_ATTRIBUTES` variable, for example:

```
team.name=platform,deployment.environment=prod
```